Activity Feed, CloudTrail data events and Data Access logs are the three records that can audit the Claude Files API, and each one covers a different way of making requests. The Activity Feed belongs to the Compliance API and covers the Claude Console, a CLI sign-in or a Developer API key. AWS CloudTrail data events cover Claude Platform on AWS. Data Access logs in Cloud Audit Logs cover Claude Models on Google Cloud (Anthropic managed), though they can miss Claude Console actions, which require the Activity Feed. You have to turn on whichever log you plan to rely on.